While testing a throwaway idea in a temporary working copy, Ken chose "Yes, and don't ask again" for a Bash command. He deleted the copy afterwards and was surprised that Claude Code kept running the command in his main project without asking.

The approval was never stored in the temporary copy. That copy was a git worktree, a separate directory with its own files and branch. In a Claude Code worktree session, this choice saves the rule to the main checkout's `.claude/settings.local.json`. The rule then applies in the main checkout and in every other worktree of the repository, and it survives the removal of the worktree where it was granted. That file in the main checkout is where Ken will find it.

A colleague on Windows would see something different. On Windows, and in the other cases where Claude Code doesn't use the repository root, the rule stays with that worktree.